A scientist holding qPCR output from QuantStudio or Bio-Rad CFX, chromatography data from Empower or Chromeleon, or cell counts from Vi-CELL BLU, Vi-CELL XR or NucleoCounter will find those instruments among the key ones named by one Anthropic skill. Its list also has NanoDrop One/Eight/8000 and Lunatic for spectrophotometry; SoftMax Pro, EnVision, Gen5 and CLARIOstar as plate readers; and SoftMax Pro, BMG MARS and MSD Workbench for ELISA. The skill is instrument-data-to-allotrope, an Allotrope format converter in the bio-research plugin of the knowledge-work-plugins GitHub repository, and its file `references/supported_instruments.md` gives every instrument along with Vendor enums.